In her company's monorepo, Farah owns the billing folder and keeps separate sign-off rules for it. She added one of the repository's own custom evaluations to those rules, and pull requests began to show **Cannot evaluate: classifier outside advisory**.

The title is from Claude Approvals, the check on GitHub pull requests that reports who still has to approve. Besides the root policy file at `.claude/approvals.yml`, a directory can have a policy file of its own. With a policy file in a subdirectory, some custom classifiers belong only under `advisory`. The restriction covers some custom classifiers, not all of them, and this title signals that a classifier it covers has been placed elsewhere.

Farah's fix is to move the classifier under `advisory`. For the state of each classifier run, she can also open **Classifier results** in Claude's comment on the pull request.